To make a web app's own interface disappear when Zoom's full-page Client View takes over, define styles that depend on a marker class on the body:

```css
body.meeting-active .your-app { display: none !important; }
body.meeting-active { background: #000 !important; }
```

The marker is switched on in the success callback of `ZoomMtg.init`, the Meeting SDK's web initialization call:

```javascript
document.documentElement.classList.add('meeting-active');
document.body.classList.add('meeting-active');
```

With the class present, `.your-app` is hidden and the body turns black. This `meeting-active` pattern is the one given by the `build-zoom-meeting-sdk-app` skill in the partner-built Zoom plugin in `anthropics/knowledge-work-plugins`.